To deny reading `.env` in the Claude Code managed settings of one RBAC Group, a Claude Enterprise administrator places `Read(./.env)` in the `deny` list under `permissions` and sends that as the whole `settings` document. With curl, an organization-level Admin API key scoped `write:claude_code_managed_settings` and the required beta header, the request looks like this:

```bash
curl https://api.anthropic.com/v1/organizations/claude_code/managed_settings/rbac_groups/$RBAC_GROUP_ID \
    -H 'Content-Type: application/json' \
    -H 'anthropic-version: 2026-10-21' \
    -H 'anthropic-beta: ce-claude-code-managed-settings-2026-10-06' \
    -H "Authorization: Bearer $ANTHROPIC_API_KEY" \
    -d '{
          "settings": {
            "permissions": {
              "deny": [
                "Read(./.env)"
              ]
            }
          }
        }'
```

The operation being called is Set RBAC Group Claude Code Managed Settings, part of the beta Claude Code Managed Settings API.